**Prompt-type hooks in Claude Code**

`"type": "prompt"` is a second way to define a Claude Code hook, alongside `"type": "command"`, which runs a shell command. A prompt hook carries its instructions in a `"prompt"` field. The claude.com article "Claude Code power user customization: How to configure hooks" (December 11, 2025) uses one in its example Stop hook, the event that fires when Claude finishes responding:

```json
{
  "hooks": {
    "Stop": [
      {
        "hooks": [
          {
            "type": "prompt",
            "prompt": "Review whether the task is complete. If all requirements are met, respond with 'complete'. If work remains, respond with 'continue' and specify what still needs to be done."
          }
        ]
      }
    ]
  }
}
```